`client.beta.agents.create()` is the required first step, ahead of any session, in a Claude Managed Agents flow written with the Python SDK. A session needs an agent that already exists. The `model`, `system` and `tools` settings are set on the agent object, and the session then refers to that agent.

```python
agent = client.beta.agents.create(
    name="Code Reviewer",
    model="claude-opus-5-6",
    system="You are a senior code reviewer.",
    tools=[{
        "type": "agent_toolset_20260401",
        "default_config": {"permission_policy": {"type": "auto"}},
        "configs": [
            {"name": "web_fetch", "enabled": False},
            {"name": "web_search", "enabled": False},
        ],
    }],
)
```